A city transit agency's developer has November 2026 Claude costs listed by project ID and now needs readable labels for the board packet. She is about to type November 30 as the end of the range, the way she would on a calendar.

The end date works differently on Get Chat Project Usage and Get Project Usage, the two Claude Enterprise Analytics API endpoints that return claude.ai project names. Each accepts `starting_date` and `ending_date`, and `ending_date` is exclusive: the day it names falls outside the range. To cover all of November, she sends the first day of December:

```
starting_date=2026-11-01
ending_date=2026-12-01
```

These differ from `starting_at` and `ending_at`, the timestamps on the Usage and Cost Analytics API cost request. That project-grouped report is in beta, for Claude Enterprise organizations with access to project tags.